The `oss-review` skill in Anthropic's `ip-legal` plugin (claude-for-legal repository) can do more when connected to Jira, Linear or Asana. With a connection it can monitor incoming OSS clearance requests, track clearance status across requests, and respond directly in the ticket by flagging incomplete info, asking for the repo link, and returning the license-family classification. Without a connector, the user pastes the ticket or describes the request, and it is handled one at a time. `CONNECTORS.md` at the repo root explains how to add a ticketing connector.